# Preserved thinking and LLM gateways in Claude Desktop on 3P

Sessions in the Claude and Code tabs of Claude Desktop on 3P run on Claude Code, which sends their requests to the organization's LLM gateway, and the gateway passes them to a model provider. On models with preserved thinking, that middle position carries a specific obligation.

With preserved thinking, the provider ties each thinking block that Claude produces to the `system`, `tools`, and `messages` content that preceded it. A session includes the thinking blocks from earlier turns in its later requests. If the content those blocks were tied to is no longer the same, the provider can reject the request.

The gateway therefore has to deliver `system`, `tools`, and `messages` exactly as the session sent them. This includes the attribution block, which Claude Code places first in the `system` array.

Two situations in which the provider can answer with a `400` show the mechanism at work:

1. **Changed earlier content.** The error message says that the block is `bound to a different conversation`. The change can come from the gateway, or it can follow a Claude Desktop update, for example.
2. **A rerouted alias.** When an administrator points a model alias at a different model, a conversation that began before the change sends the earlier model's thinking blocks to the new one. The error message says that a thinking block's signature is invalid. Before Claude Desktop 19.28495.1, a conversation reopened after the change leaves those blocks out, provided the gateway's responses name the model behind the alias.

Sessions can recover from these rejections, which is the gateway's second obligation. When the provider's status code and error body arrive unchanged, the session drops the earlier thinking blocks and retries, and the user sees nothing but the reply.